**Worked Example: Reviewing a Store's Meta Ads with Facebook Ads Optimizer - Automations.app**

Suppose a shop owner already has a Meta Ads audit and wants to decide what to do next. Four skills in Facebook Ads Optimizer - Automations.app, a plugin in the Claude marketplace, apply. The order here is one possible arrangement, and the skill descriptions come from the plugin's listing.

1. **Check the tracking.** The owner suspects that some purchases are counted twice. `facebook-ads-conversion-qa` reviews duplicate events and purchase values, together with diagnostics, measurement discrepancies and event coverage for Meta Pixel and CAPI (Conversions API). Because this skill relies on owner-provided evidence only, the owner has to supply the material.

2. **Test a budget idea.** Next, the owner considers moving spend from one campaign to another. Proposed reallocations are within the scope of `facebook-ads-budget-bidding`, as are spend pacing, cost targets and delivery constraints. The skill reviews the idea but makes no account or budget changes.

3. **Draft fresh ads.** For a new Reels ad, the owner uses `facebook-ads-creative-copy`, which is intended for Meta ads, Reels, Stories and creative iterations. It writes evidence-based drafts of Facebook and Instagram ads, primary text, headlines, descriptions and briefs.

4. **Build the plan.** Finally, `facebook-ads-action-plan` turns the Meta Ads audit into an action plan arranged by priority. The plan includes evidence, decision thresholds, owners and next checks, and it is review-only.

At the end, the owner holds two reviews, a set of drafts and a prioritized plan to read through.